Clearing an attestation on the Security posture page in claude.ai also deletes the comment saved with that attestation. The deletion cannot be undone. It happens no matter who performs the clear: an **Owner**, a **Primary owner**, a member whose custom role has **Owner access**, or a member with **Can manage**. Members who have only **Can view** cannot clear attestations.